**One word to change when cost codes live on sessions**

Members sometimes label individual chats and sessions. Usage and cost reports in Claude Platform's Usage and Cost Analytics API, a beta under the header `analytics-usage-cost-2026-08-24`, can pick up those labels after a single substitution: write `claude_apps` instead of `claude_project`.

```
group_by[]=tags.claude_apps[cost_code]
tags[claude_apps][cost_code][]=CC-4410
```

SDK and `ant` CLI users place keys and values inside the `tags` filter (`--tags` in the CLI, `Tags` in C# and Go), under `claudeApps` in Java and PHP, `ClaudeApps` in C# and Go, and `claude_apps` elsewhere. Request logs can show whatever key and value the filter carries, because both travel in the URL.